**Registration came back `pending_configuration` with a null template version. Did something break?**

Nothing broke. That's the expected reply when you register an Amazon S3 bucket for customer-owned storage in Enterprise Frontier Safeguards (EFS, in beta) through the Admin API:

```json
{
  "type": "external_storage",
  "id": "estrg_01SDCCSbTxrXDpWc1phhtcfK",
  "display_name": "Claude retention",
  "provider_config": {
    "type": "aws",
    "account_id": "111122223333",
    "bucket_name": "acme-claude-retention",
    "region": "us-east-1"
  },
  "status": {
    "type": "pending_configuration"
  },
  "setup_template_version": null,
  "created_at": "2026-10-08T17:00:00Z",
  "updated_at": "2026-10-08T17:00:00Z"
}
```

The object is an External Storage, meaning Anthropic's record of your bucket. It carries your `display_name` and `provider_config` along with the `created_at` and `updated_at` timestamps. Hold on to the `id`, recognizable by its `estrg_` prefix, because later setup steps use it.